Ingrid administers developer tooling at a logistics firm and distributes a set of hooks centrally, so that every agent runs the same formatting step. Last month a bad rollout kept those hooks from loading, and she wants the company's agent app to flag that in the future.

The hooks that she distributes live in managed settings, the settings that an administrator controls. Version 0.3.329 of the Claude Agent SDK for TypeScript added a warning for when hooks in managed settings fail to load. It arrives as a `system/informational` message tagged `managed_hooks_not_loaded`.

Ingrid asks the app's developers to move to 0.3.329 or later, look for `system/informational` messages with the `managed_hooks_not_loaded` tag, and forward them to her team's alert channel.